**After compacting, I want the last few exchanges left exactly as they were, thinking included. What order does the next request go in?**

Put the `compaction` block first, then the recent turns word for word. With on-demand compaction, released in beta for the Messages API on the Claude API on September 14, 2026 (beta header `compact-2026-09-04`), the API returns a signed `compaction` block that summarizes the messages you sent. That block takes the place of those messages, so don't resend them. Keeping recent turns after the summary is optional. As for thinking, there is a condition: on models with preserved thinking, the thinking in the kept turns can stay valid.